**Adding more mods to a Claude Code mod test**

Some tests need other mods beside the one being tested, for example a mod for a policy mod (one listed in `prependPlugins`) to allow or refuse. In the Claude Code test kit you write those extra mods directly in the TypeScript test file, giving every one a `name` and a `register` function. They reach the test through an options object placed ahead of the test body, under the key `plugins`:

```typescript
const runner = {
  name: 'runner',
  register(on) {
    on('tool.call', async ($, e, next) => {
      await $.process.run(['ls'])
      return { result: 'runner answered' }
    })
  },
}

test('refuses a mod that starts a process', { plugins: [runner] }, async ($, on) => {
  // test body
})
```